**I've taught for twenty years and I'm wary of this. If I give Claude for Teachers my class data, what comes back, and does it end up deciding what my students do?**

The decision stays with you. Give Claude for Teachers a folder of class data, such as scores, attendance and grouping notes, and it returns two things. One is a class report. The other is a lesson that gives each group of students the personalized work they need. You then decide what reaches the classroom, so the lesson is yours to use or set aside. Claude for Teachers is Anthropic's product for educators, and verified US K-12 educators can use it free.